Three named curves are acceptable when the certificate authority (CA) that you bring to an MCP tunnel in Claude Enterprise has an ECDSA key: P-256, P-384, and P-521. An administrator who already holds an ECDSA root should confirm that its curve is on that list. Someone generating a fresh CA has no need to compare them, because the choice for a new tunnel CA is ECDSA P-384.